Raj, the lone developer behind a bookkeeping connector, sees "Couldn't reach the MCP server" in Claude on one attempt and "Authorization failed" on another. He is about to write to support with only a description of what he clicked.

Both messages have a structured walkthrough in the Claude connector guide called Troubleshoot your connector. It covers DNS resolution checks and OAuth discovery diagnostics, and it explains how to find the reference ID that starts with `ofid_`.

Raj runs the DNS resolution checks and the OAuth discovery diagnostics first, using his server-side logs and the MCP Inspector to see what his MCP server is doing. If the connector still fails afterward, he locates the `ofid_` reference ID and includes it in his support request about the failure.